**Why Canopy has no save button**

There is no save button in the design because each mutation, meaning each change to data, fires an API call, which makes saving automatic. Those calls go to a Lambda API that keeps all data in DynamoDB, while React Query handles caching, optimistic updates and refetching in the background. This arrangement is the data persistence design of Canopy, a JIRA-like project management application, as written in `prompts/canopy/BUILD_PLAN.md` in the archived GitHub repository anthropics/riv2025-long-horizon-coding-agent-demo.